`user_actor` and `api_actor` are the two forms that the `actor` field takes in Claude Code Analytics API responses. A `user_actor` carries `email_address` and represents someone who authenticates through OAuth, the most common case. An `api_actor` carries `api_key_name` and represents someone who authenticates with an API key. Within a record, an OAuth user looks like this:

```json
"actor": {
  "type": "user_actor",
  "email_address": "developer@example.com"
}
```